Each group object in the `data` array of List Compliance Groups (`GET /v1/compliance/groups`, Claude API) has seven fields: `id`, `created_at`, `description`, `name`, `roles`, `source_type` and `updated_at`. They cover the group's identifier, creation time, description, name, assigned role IDs, method of creation and last update time.

```json
{
  "id": "rbac_group_012rppKaSVsmTo6NqRDXQXNF",
  "created_at": "2025-03-12T18:22:41.123456Z",
  "description": "All members of the engineering organization",
  "name": "Engineering Team",
  "roles": [
    "rbac_role_01SGBg3kEnZrdsVR2QmyJbvD",
    "rbac_role_01HtCd4mFoAseWS3RnzKcwE7"
  ],
  "source_type": "scim",
  "updated_at": "2025-03-14T09:05:17.456789Z"
}
```